**What does `render_citation_page` return? Text?**

It returns images. The CAIS tool `render_citation_page`, which Claude calls in Anthropic's Claude for Financial Advisors plugin to show a page CAISey cited, gives back a `pages` list. Each entry in that list has a `page_num` and an `image_base64` field holding a JPEG of the page.

These results can be very large. According to the plugin's CAIS cited-pages rules, one page has run to about two million characters, which is more than a client may pass on whole. For that reason the rules have Claude show or save pages only if every page came back whole, and report a result that was cut short.